# Worked Example: Decoding "ask todd to do the PSR for oracle"

The memory-management skill in Anthropic's productivity plugin (anthropics/knowledge-work-plugins on GitHub) instructs Claude to decode shorthand every time before acting. Its fictional example shows how the lookup proceeds from `CLAUDE.md`, the hot cache of common entries, into the larger `memory/` directory.

```
User: "ask todd to do the PSR for oracle"

CLAUDE.md lookup:
  "todd" → Todd Martinez, Finance ✓
  "PSR" → Pipeline Status Report ✓
  "oracle" → (not in hot cache)

memory/glossary.md lookup:
  "oracle" → Oracle Systems deal ($2.3M) ✓
```

Two of the three terms resolve at the first tier, which is intended to handle 90% of cases. The third falls through to the second tier, `memory/glossary.md`. Had the glossary also lacked "oracle" and nothing else explained it, the fourth and final step would be to ask the user and learn the term.

The third tier, `memory/people/` and `memory/projects/`, is for rich detail when a task needs it. Suppose the task is to draft an email to Todd about the PSR. `CLAUDE.md` has already identified the person and the acronym. The profile `memory/people/todd-martinez.md` adds that he prefers Slack and is direct. Reading the short file for parsing and the deeper files for execution is what the skill calls progressive disclosure.

The lookup depends on how the person was saved. When asked to remember someone, Claude is told to create or update `memory/people/{name}.md` and to list them in Key People in `CLAUDE.md` if they are important. It is also told to capture nicknames, which the skill treats as critical for decoding. The sample profile includes this line:

```markdown
**Also known as:** Todd, T
```